**Nobody on my team edits the system prompt, yet `prefix_diff.py` keeps printing `system[1] changed at char N`. How?**

Your template is fixed, but its output isn't. That line marks `system_rerendered`, the preserved-thinking break on the Claude API in which the harness rebuilds the system prompt on each request with content that varies: an account line, feature flags, memory or instruction files, the time, the working directory or a version string. Replayed `thinking` blocks are checked against the conversation that preceded them, so the difference invalidates them.

Search for time or environment reads near your prompt builder, and for templates rendered per request. Then render the prompt once, store those exact bytes with the conversation, and send the stored copy on every later request.